**Two ways past a locked settings file**

A freelance web designer, Tomás, once restricted where Claude Code may write on his laptop. Now every request to adjust Claude Code's own preferences fails with a message that writes to settings files are blocked. He wants one small change today and wonders how to undo the restriction later.

The restriction is `permissions.blockWritesOutsideWorkingDirectories`, which blocks writes outside the session's working directories and also blocks Claude from writing Claude Code settings files. For today's change, Tomás edits the settings file himself, for example `~/.claude/settings.json`. Adding its directory with `/add-dir` doesn't help, because Claude Code then refuses the write as a settings file.

If he wants Claude to edit settings files again, he takes two steps. First, he removes `permissions.blockWritesOutsideWorkingDirectories` from every settings file that sets it, not just one of them. Then he restarts Claude Code.